Permissions and Bash sandboxing act in sequence on every shell command Claude wants to run in Claude Code. Permissions come first and decide whether the command runs: Claude Code checks your permission rules and permission mode, where Manual mode can ask for your approval and auto mode can approve without asking. Sandboxing comes second and limits the command during execution. By default, the operating system allows or blocks its file writes, and a blocked write fails with an error. Claude Code also checks which websites and servers the command connects to.